**Q: The Claude Code Security Reviewer lists "Adaptive Learning." So it trains itself on our codebase over time?**

That isn't how the term is defined. In the README of anthropics/claude-code-security-review, "Adaptive Learning" is described as "Can be customized with organization-specific security requirements," so it refers to customization that you supply. The README lists it as one of the GitHub Action's benefits over traditional SAST (static application security testing). Another benefit on that list is "Detailed Explanations": the reviewer provides clear explanations of why something is a vulnerability and how to fix it. These are the README's claims. For customization, the action accepts the inputs `custom-security-scan-instructions` and `false-positive-filtering-instructions`, each a path to a text file.